**Porting an EFS monitoring script from PHP to C#. It reads `retiredBuckets` and `expiresAt` today, so I assume those names carry over?**

They change case. The C# SDK capitalizes the first letter, and so does the Go SDK. In both, the Enterprise Frontier Safeguards (EFS) data controls fields are `RetiredKeys` for the API's `retired_keys`, `RetiredBuckets` for `retired_buckets`, and `ExpiresAt` for `expires_at`. The lowercase-first forms that you use now belong to PHP and Java. The meaning is identical in each language: when you retrieve a Google Cloud project's data controls through the beta data controls API, `RetiredKeys` and `RetiredBuckets` list resources that EFS has stopped using for new data, and `ExpiresAt` says how long you must keep each one working.